Lars tests a Windows meeting app for a sports federation. His test plan has two lines he cannot yet trace to code: "a participant asks for captions to begin" and "the ask is accepted".

Both events have callbacks in `IClosedCaptionControllerEvent`, the caption event interface of the Zoom Windows Meeting SDK. The Windows captions guide in the Zoom plugin, a partner-built Claude plugin in Anthropic's knowledge-work-plugins repository, declares them:

```cpp
virtual void onStartCaptionsRequestReceived(
    ZOOMSDK::ICCRequestHandler* handler
) override;

virtual void onStartCaptionsRequestApproved() override;
```

`onStartCaptionsRequestReceived` is called when someone requests to start captions, and it receives one argument, an `ICCRequestHandler*` named `handler`. `onStartCaptionsRequestApproved` is called when a caption request is approved, and it takes no parameters. Lars can link the first line of his plan to the callback with the handler and the second line to the parameterless one.